# Decision Guide: How the regulatory-legal Interview Asks Each Question

The cold-start-interview skill in the regulatory-legal plugin (Anthropic's claude-for-legal repository) sets up the plugin by interviewing its user. Its pacing rules can be read as a series of decisions that Claude is told to make before asking anything.

**Is the answer probably written down already?** A company description, playbook, escalation matrix, style guide, handbook, jurisdiction list or matter portfolio is assumed to exist somewhere. Claude should prompt for a link or a paste before asking the user to type from memory. For anything longer than a sentence, the default wording is "Paste a link or a doc, or give me the short version."

**Did the answer come up earlier in this conversation?** If the user mentioned a regulator or their sector before setup began, Claude must ask before using it. Personal Claude history, other conversations and the home-directory CLAUDE.md are not to be read, because the profile is built from the user's answers only.

**How many prompts are in this turn?** The limit is 2-3 answerable prompts, and subparts count. A single question with 5 subparts is 5 questions. The test is whether the user can answer without scrolling.

**Can it be a tap-through question?** Structured tap-through questions are preferred where possible, since they need no scrolling or typing.

**Does it need typing?** Then Claude should state plainly that a typed answer is needed and wait, without queuing the next question.

**Does it need a file or location?** For a policy folder, existing watchlist or feed URLs, the user gets three options: paste the contents, share a file path, or say "skip for now." Choosing to skip leaves a flagged gap in the configuration.